**I've read that pdf-lib is MIT and pdfjs-dist is Apache, so they don't share a license. Does Anthropic's PDF skill reference agree?**

It agrees. The license list in the PDF skill's advanced reference, `skills/pdf/REFERENCE.md` in Anthropic's anthropics/skills GitHub repository, puts pdf-lib under the MIT License and pdfjs-dist under the Apache License. pdf-lib is the JavaScript library that the reference describes as creating and modifying PDF documents in any JavaScript environment. Within the same list, pdf-lib shares its MIT License with pdfplumber, and pdfjs-dist shares its Apache License with qpdf.